**Autonomous maintenance in CI/CD: the case of CircleCI's Chunk**

CircleCI is a medium-sized software company in North America. Its CI/CD (continuous integration and delivery) platform processes billions of jobs a year for teams at Okta, Hinge and Hugging Face. The company built Chunk, an autonomous AI agent made with Claude, to find and resolve CI/CD-related maintenance issues with minimal human intervention.

The motivation came from a pattern among CircleCI's customers. While engineers concentrate on shipping features, test optimization, build fixes and pipeline improvements collect in backlogs, and technical debt compounds. CircleCI sees the problem growing as AI tools generate code faster than teams can maintain it. Its goal was an agent that could take on routine maintenance and check its own fixes before a human ever looks at them.

Self-validation determines the design. Chunk runs as a closed loop: the input is a task written in natural language, and the output is a validated pull request (PR), a proposed code change. Inside the loop, Claude writes a fix and CircleCI pipelines test it. A failed pipeline sends Claude back for another attempt. What reaches the customer is a PR that is already "green," and the passing CI pipeline serves as attestation that the change satisfies testing, linting and static analysis standards.

Eight CircleCI engineers built the agent. According to Anthropic's case study of CircleCI, they had working prototypes in days and production-ready capabilities in weeks.